# How to run a check before Claude Code edits files, from the Enterprise Admin Console

These steps are for an organization that manages Claude Code in the terminal from the Enterprise Admin Console. Developers need Claude Code 2.1.336 or later.

**1. Put the program on every computer.** The console sends the hook setting and nothing more; installing the program is your job. With `onFailure` set to `block`, a computer that lacks the program has every matching tool call blocked.

**2. Write the hook.** Give `command` a full path and include `args`. Written this way, the program is launched directly by Claude Code, with no shell involved. The following `PreToolUse` hook runs before Claude uses its Write, Edit, or NotebookEdit tool, and it blocks the change when the program fails:

```json
{
  "hooks": {
    "PreToolUse": [
      {
        "matcher": "Write|Edit|NotebookEdit",
        "hooks": [
          {
            "type": "command",
            "command": "/opt/corp/bin/license-scan",
            "args": ["--stdin"],
            "onFailure": "block"
          }
        ]
      }
    ]
  }
}
```

**3. Save it in the right place.** To reach everyone, open **Organization settings > Products > Claude Code**. To reach one group, open **Organization settings > People > Permission policies**, select the group's policy, and find the JSON in its **Claude Code** section. Add the settings and click **Save changes**.

**4. Confirm delivery.** Ask a developer to start Claude Code again and run `/status`. The **Managed settings (remote)** row lists which of `hooks` and `statusLine` came from your JSON. Seeing `hooks` there doesn't prove that the hooks loaded, because the row names them even when Claude Code couldn't read them. A settings error at startup reports that case.